# What the Message Batches API accepts

The Message Batches API on Claude Platform accepts almost any request that the Messages API accepts. Batchable features include:

* Vision
* Tool use, with all server tools: web search, web fetch, code execution, MCP connectors, advisor, and tool search
* System messages
* Multi-turn conversations
* Extended thinking
* Resumable Messages (beta), which continue a long response in a later request
* Most beta features